**Q: In the Claude Cookbook RAG guide, I assumed Claude produces the embeddings. Which Claude model does that?**

Claude isn't the embedder there. In the Claude Cookbook's retrieval augmented generation (RAG) guide, published July 2, 2024, the Python `VectorDB` class gets its embeddings from Voyage AI, using the `voyage-2` model. Its constructor falls back to the `VOYAGE_API_KEY` environment variable when you pass no key:

```python
if api_key is None:
    api_key = os.getenv("VOYAGE_API_KEY")
self.client = voyageai.Client(api_key=api_key)
```

Texts are then embedded in batches of 128:

```python
batch_size = 128
result = [
    self.client.embed(texts[i : i + batch_size], model="voyage-2").embeddings
    for i in range(0, len(texts), batch_size)
]
self.embeddings = [embedding for batch in result for embedding in batch]
```

The last line flattens the batches into one list of embeddings.